**Can someone explain, for a beginner, how an agent calls an authenticated API without ever seeing the key?**

Claude Managed Agents (beta) does this with vaults, which store secrets for you. When a vault holds an environment variable credential, code in the sandbox reads only a placeholder. Managed Agents puts the real value in as an HTTPS request goes out, and only when that request is headed to a host the credential allows. The model therefore has no direct access to the secret.

One gap remains: responses come back to the sandbox unredacted. If a service returns the secret, as an endpoint that echoes request headers would, the sandbox receives the real value. Environment variable credentials are also unavailable with self-hosted sandboxes.